**If I move someone from Premium down to Standard on our Claude Team plan today, does it happen right away and do we get credited for the rest of the period?**

Neither happens at the moment you submit it. A move from Premium to Standard takes effect at your next renewal, and for annual plans that means the annual renewal date. No prorated refund is issued when you make the change. It's worth telling the member what to expect, too: Premium is Standard plus higher usage limits, so a person moved to a Standard seat will have lower usage limits than they had on Premium.